An interrupted oncall setup in Slack does not have to be redone from the top. The next run picks up at the earliest step with a failing check, which is possible because each setup step closes with a check confirmed against the actual artifact rather than assumed. The skill that works this way is `oncall-init`, part of the claude-tag-oncall plugin in Anthropic's claude-tag-plugins repository.